**Normalizing system text can wipe out all earlier reasoning**

A wrapper that gathers all system text into one place before calling the Claude API causes the widest possible damage to preserved thinking: each `thinking` block in the conversation becomes invalid. The caller may never notice the cause, because the rearrangement happens inside the forwarding layer. Libraries, proxies and gateways avoid this by leaving messages where the caller put them. The specific operation to rule out is relocating a mid-conversation `role: "system"` message into the top-level `system` field.